A request body that the Claude API accepts is not a safe template for a resource in the beta Anthropic Terraform provider, because the two shapes can differ. An agent's `tools` entries in Terraform, for instance, are keyed by type, as in `{ agent_toolset_20260401 = {} }`. For a configuration that already works, open `examples/` in the provider's repository. For exact arguments, read the resource's Terraform Registry page or its file under `docs/resources/`.